A contractor is cutting the Claude API bill for a real-estate listing generator. Her change adds prompt caching for the style guide that opens every request. The client's lead developer reads the diff and asks how he can see the effect for himself, since a claim in a pull request description proves little.

She ships a cache probe alongside the caching change. The probe is a scratch script for the project's own stack. It sends one representative listing request twice, byte-identical, and prints `input_tokens`, `cache_creation_input_tokens`, `cache_read_input_tokens` and `output_tokens` for both calls. It exits non-zero if the second call's `cache_read_input_tokens` is zero.

With the script delivered next to the diff, the lead developer runs the before/after comparison himself: once against the old request, once against the changed one. He compares the printed meters directly. Both runs spend real tokens, so he approves that spend before running them.